**Q: The shipped upload policy doesn't fit my setup. Am I stuck with it, or can the Anthropic TypeScript SDK browser toolset take my own rules?**

You can supply your own. The `filePolicy` option of `browser_toolset_20260801` accepts any `BetaFilePolicy`, and `BetaNodeFilePolicy` is simply the implementation the SDK ships. To write a custom one, implement `BetaFilePolicy` and build on the helper `betaCheckUploadPath(path, roots)` rather than starting the path check from nothing. The helper is exported beside `BetaNodeFilePolicy`:

```ts
import { betaCheckUploadPath } from '@anthropic-ai/sdk/helpers/beta/toolsets/node';
```

Pass your implementation as `filePolicy` when you construct the driver. The SDK runs it on `file_upload` before `confirm` and before the call reaches the driver, and an exception from it refuses the call.